**Q: Can I still swap tools halfway through a session on Claude Mythos 5.2, or is the tool list frozen now?**

You can still change them with mid-conversation tool changes (beta), which let you add or remove tools during a conversation without editing earlier turns. That is the adjustment to make under preserved thinking, the Messages API check that covers all API accounts on Claude Mythos 5.2. The check returns an error by default when the tools, system prompt, or messages preceding a prior thinking block (an encrypted record of Claude's reasoning) have been modified, so rewriting your original tool definitions can trigger it. On Amazon Bedrock, Google Cloud Vertex AI, and Microsoft Foundry, confirm the feature's availability before relying on it.